**What does effort level change?**

*Q: Effort level in Claude Code. What does it do, which models?*

A: It is the setting that controls adaptive reasoning, the mechanism by which the model decides on each step whether to think at all and how much. Raising effort gets you more thinking tokens and deeper reasoning. Lowering it makes responses faster and cheaper.

Effort is supported on these models:

- Fable models
- Opus 4.6 and later
- Sonnet 4.6 and later
- Haiku 5.5

A tricky refactor is a reason to turn it up, while a run of small mechanical edits is a case where the speed and cost of lower effort may matter more.